The belief that AI will transform whichever part of financial services carries the heaviest administrative load and offers the most upside for automation led three former Revolut executives to start a company. One of them, Philipp Burda, had run AI initiatives at Revolut and seen how large language models could automate middle- and back-office work. He became CPO of the new company, with Mark Swan as CEO and Ivan Chalov as COO. The company they founded is Nevis, a wealth management AI platform and Anthropic customer.